**What has to be signed before a plugin contribution is merged**

A developer who wants to get a change merged into Anthropic's collection of SaaS plugins for the @claude agent has to sign a legal document first. Instructions arrive as a comment from a bot on that developer's first pull request. The document is Anthropic's Contributor License Agreement, or CLA, and the requirement appears in the CONTRIBUTING.md file of anthropics/claude-tag-plugins, the GitHub repository in which every connected service is a separate plugin.